**Q: Minimal example, please: one entry of a Claude Message Batch in Rust, with model, prompt and token limit.**

One entry takes two builders in the Anthropic Rust SDK. The first, `BatchCreateRequestParams::builder()`, holds what is sent to the model: the model name, the messages and `max_tokens`. The second, `BatchCreateRequest::builder()`, wraps those parameters together with a `custom_id`, the label you choose for the request.

```rust
let id = "request-1";
let prompt = "Summarize Hamlet";

let params = BatchCreateRequestParams::builder()
    .model("claude-opus-5-6")
    .messages([MessageParam::user(prompt)])
    .max_tokens(16000)
    .build();

let request = BatchCreateRequest::builder().custom_id(id).params(params).build();
```

Build the parameters first, because the second builder receives them through `.params(params)`. Both builder types come from `anthropic::types::messages::batches`, and each chain ends with its own `.build()`.